**Q: Our repo lists plugins in `enabledPlugins` and their marketplaces in `extraKnownMarketplaces`. A teammate opened Claude Code, the marketplaces got set up, but the plugins weren't loaded. Why?**

That matches a change in Claude Code 2.1.349 (December 16, 2026). The release changed interactive sessions to stop loading uninstalled plugins from a project's `enabledPlugins` when the project's `extraKnownMarketplaces` are set up. Setting up the marketplaces therefore no longer brought in plugins that the teammate had not installed. There are two ways forward. Your teammate can install the plugins, or run this command in the session:

```text
/reload-plugins
```

The change was reported for interactive sessions and concerns plugins that the project lists but that aren't installed.